**Q: I've built agents on other frameworks and I like seeing exactly what goes to the model. Can the Agent SDK Workshop's demo show me that, or is it hidden?**

It can show you. The Agent SDK Workshop, which uses the Claude Agent SDK for Python, runs its guided demo agent with `./workshop demo`. Adding the `--show-prompt` flag displays the full context that the SDK is sending to the model:

```bash
./workshop demo                 # run the guided demo agent
./workshop demo --show-prompt   # see the full context sent to the model
```

Use the plain command to work through the exercise and the flag when you want to inspect what the model receives. On Windows, prefix the command with `python`, as in `python workshop demo --show-prompt`.